Two teammates set up Claude Code in Zed on the same afternoon, and both found their keybindings untouched. Priya keeps her editor configuration in a dotfiles repository and links it into place. Daniel's configuration folder was copied over from another user account.

Both had run Claude Code's `/terminal-setup`, and the first line of each message names a different cause.

Priya saw `Your Zed keymap is a symbolic link, so it was left unchanged.` This means her `keymap.json` links to another file.

Daniel saw `Couldn't read your Zed keymap, so it was left unchanged.` This means Claude Code couldn't read the file, for example because of file permissions.

In both cases nothing was modified, and the message gives the keymap's path plus a block to copy into its top-level array:

```json
{ "context": "Terminal", "bindings": { "shift-enter": ["terminal::SendText", "\u001b\r"] } }
```